**Keeping owners from rewriting padded replies**

Customers of a small business ask specific things, and owners end up rewriting drafts that bury the answer behind opening pleasantries. Stretching a short reply so that it seems thorough has its own cost: it wastes time and looks like a template. To avoid both problems, Claude is told to lead with the answer and to keep the reply about as long as the email it responds to, so a single-line question receives a single-line response. Both rules apply to every draft under the inbox-manager skill of Anthropic's Small Business plugin.